Lucía inherited a launch script that starts Claude Code on `my-gateway-opus[1m]`, but the model behind that gateway name holds only 400,000 tokens. She declared the smaller size in an environment variable, and it seemed to be ignored.

When an unrecognized ID contains `[1m]`, in upper or lower case, Claude Code assumes a 1M context window, and a `CLAUDE_CODE_MAX_CONTEXT_TOKENS` value under 1M has no effect alone. A second variable resolves it:

```bash
export CLAUDE_CODE_DISABLE_1M_CONTEXT=1
export CLAUDE_CODE_MAX_CONTEXT_TOKENS=400000
```

With `CLAUDE_CODE_DISABLE_1M_CONTEXT=1`, Claude Code sizes the ID as though the suffix were absent, so the declared window applies and proactive compaction stays on. Because 400,000 exceeds 200K, Lucía should expect a warning that the 200K limit isn't enforced; it is normal in this configuration.